**One search or two, same answer**

Say the person who wrote an eval solved a case by searching once and opening a file, then encoded those two tool calls as the pass condition. A Claude agent that searches twice, words its reply differently and reaches the correct, well-grounded result is scored as a failure although nothing is wrong with its work. Dropping the demand for a fixed sequence, wording or intermediate step, and checking only correctness and grounding, repairs this. A grader built that way grades outcomes, not paths.